The chat window stayed blank for the whole thinking phase, then the reasoning recap appeared all at once as thinking ended. That outcome is possible on the Claude API even when a developer asked for readable text during thinking. The readable summary, chosen through the `display` field of the thinking configuration and meant for chat UIs, arrives on some models only after thinking finishes. On those models it covers none of the wait, so whether it helps depends on the model in use.